**Q: Update types in the stakeholder-update skill? Which one fits an escalation?**

An escalation is an Ad-hoc update. The stakeholder-update skill in Anthropic's Product Management plugin distinguishes four types, and Claude is told to ask which one you want. Weekly is the regular-cadence update on progress, blockers and next steps. Monthly sits at a higher level and summarizes trends, milestones and strategic alignment. Launch announces a feature or product launch along with its details and impact. Ad-hoc is a one-off update for a specific situation, and the examples the skill gives are an escalation, a pivot and a major decision.